**When my agent gets an evaluation task wrong, I want to see how it got there. Does the Cookbook's tool evaluation example capture any of that, or only the answer?**

It captures the approach too. In the Claude Cookbook "Tool evaluation" notebook (Python, September 10, 2025), the system prompt `EVALUATION_PROMPT` requires the agent to write an account of its work inside `<summary>` tags. That account must cover five things: the steps the agent took to complete the task, which tools it used along with their order and the reason for each, the inputs it passed to each tool, the outputs that each tool returned, and how it arrived at its response. The summary is extracted from the agent's final text and kept with the task's result, next to the expected and actual answers.